**Q: Checking my understanding of Zoom Contact Center: listing address book contacts or units takes a different scope from getting a single one, yes?**

Yes. The Zoom plugin's granular scopes reference, in Anthropic's knowledge-work-plugins repository, gives listing its own scopes: `contact_center:read:list_address_book_contacts:admin` for contacts and `contact_center:read:list_address_book_units:admin` for units. Operations on a single item use the resource `address_book_contact` or `address_book_unit`, combined with `read` to get, `write` to create, `update` to update and `delete` to delete. Getting one contact is therefore `contact_center:read:address_book_contact:admin`, and creating a unit is `contact_center:write:address_book_unit:admin`.